While tuning prompts for a photography exposure coach, a developer wants console output in which Claude's working is labeled and clearly apart from the advice a user would read. Her first plan was to split one long string on a marker.

A Claude API response needs no splitting, because its content is a series of blocks, with thinking and answer text as separate variants of `ContentBlock`. In the Java SDK, a loop checks each block for both:

```java
for (ContentBlock block : client.messages().create(params).content()) {
    block.thinking().ifPresent(t -> System.out.println("[thinking] " + t.thinking()));
    block.text().ifPresent(t -> System.out.println(t.text()));
}
```

`.thinking()` and `.text()` return `Optional<T>`, so each print runs only for the matching kind of block. On Fable 5/5.1/5.2, Mythos 5/5.1/5.2, Opus 4.7+ and Sonnet 5+, thinking text is empty by default, so `params` should include:

```java
.thinking(ThinkingConfigAdaptive.builder().display(ThinkingConfigAdaptive.Display.SUMMARIZED).build())
```